**Q: Finance wants a copy of our filing tracker, and my boss wants something short for Slack. How do I get data out of the corporate-legal plugin's entity-compliance skill?**

A: Both come from the export mode of that skill, which is in Anthropic's claude-for-legal GitHub repository:

```
/corporate-legal:entity-compliance --export [--format csv|table]
```

The command produces a flat export suitable for sharing with finance, legal ops or an outside registered agent. CSV is the default format, so plain `--export` covers the finance request.

For Slack, add `--format table`. That option produces a markdown table meant for pasting into a report or Slack message. The table shows only the next 90 days of filings, so filings due later than that do not appear in it.